**How to prepare Claude Code for remote MCP servers on a proxied network**

These steps suit a machine that uses a proxy and connects to several remote MCP (Model Context Protocol) servers over HTTP or SSE.

1. Name the proxy and its exceptions. `HTTPS_PROXY` specifies the HTTPS proxy server for network connections. `NO_PROXY` lists the domains and IPs that receive requests directly, skipping the proxy.

2. Pin the OAuth callback port if a server uses pre-configured credentials. `MCP_OAUTH_CALLBACK_PORT` fixes the port for the OAuth redirect callback, and serves as an alternative to passing `--callback-port` when adding the server.

3. Decide how many servers connect at once. By default, up to 20 remote servers connect in parallel during startup, and `MCP_REMOTE_SERVER_CONNECTION_BATCH_SIZE` changes that number. Local stdio servers have a separate limit, `MCP_SERVER_CONNECTION_BATCH_SIZE`, whose default is 3.

4. Allow for slow requests. HTTP, SSE, and claude.ai connector servers time out each request after 60 seconds by default. A value above 60000 milliseconds, in `MCP_TOOL_TIMEOUT` or in a server's `timeout` field in `.mcp.json`, lifts that limit. Smaller values shorten the overall tool-execution timeout without moving the 60-second limit. Stdio and WebSocket servers are not subject to a per-request timer.

```bash
export HTTPS_PROXY="http://proxy.example.com:8080"
export NO_PROXY="internal.example.com"
export MCP_OAUTH_CALLBACK_PORT="8765"
export MCP_REMOTE_SERVER_CONNECTION_BATCH_SIZE="10"
export MCP_TOOL_TIMEOUT="180000"
claude
```

Shell variables last for that terminal session. To apply them every time `claude` runs, place them under the `env` key in `~/.claude/settings.json`.